**Q: I'm writing a response model for our provisioning script. What comes back when the Claude API creates a telemetry destination successfully?**

You get HTTP 200 and a single object whose `type` is `"telemetry_destination"`. For `POST /v1/organizations/telemetry_destinations`, the top-level fields are:

- `id`
- `created_at`
- `delivery_health`
- `display_name`
- `endpoint_url`
- `header_names`
- `state`
- `traces`
- `type`
- `updated_at`
- `workspaces`

The `id` is the destination's unique ID in the form `tdst_...`, and the two timestamps use date-time format. `display_name` is null when you didn't set one. Model `delivery_health`, `state`, `traces` and `workspaces` as nested objects, and `header_names` as an array of strings. The returned `endpoint_url` is the OTLP/HTTP base URL exactly as you registered it.